A clinical operations associate has been told to gather "whatever the AI needs" for a protocol draft, and she faces a shared drive with hundreds of folders. She isn't sure whether the animal safety studies belong in the pile.

They do. To draft a clinical trial protocol with Claude, the required attachments are the company's internal documents on the drug, the prior clinical data, and all preclinical data, including toxicology. Most of a protocol comes from company documents and prior clinical data, and Claude drafts from the files it is given.

One thing stays out: personal health information should not be in the attached files, so she checks each document before adding it. She also adds the company's protocol template as a Markdown (.md) file, plus the sample Clinical Trial Protocol skill and the Clinical Trials connector.